**Separate the renderer from the accumulator**

Two consumers read each delta in a Claude stream: one draws output for the user, and the other assembles the content block. The assembling side takes every delta without exception. The drawing side leaves out a repeated delta when that output is already on screen, which keeps duplicates away. To tell which deltas are candidates for skipping under Claude Platform's Resumable Messages beta, look for `replayed: true`.